**After updating Claude Code, I stopped seeing the "bash commands will be sandboxed" message at launch. Did my sandbox get switched off?**

The missing message does not tell you that. Claude Code 2.1.157, released May 29, 2026, removed the "bash commands will be sandboxed" startup banner, so its absence on that version or later is expected. What the release took away was the banner itself. Sandbox status remained visible in two places: in the output of the `/status` command, and at the moment a command was blocked. To find out whether your bash commands are being sandboxed, run `/status` in the session and read it there.